**ASOSpy: app store market intelligence for Claude**

ASOSpy is a plugin listed in the Claude marketplace. Its subject is market intelligence for the two large mobile app stores, Apple's App Store and Google Play. Market intelligence here means information about apps and the market they compete in, as opposed to information about building or publishing an app.

The plugin has two parts. The first is the ASOSpy MCP server, which is the connection through which Claude reaches ASOSpy's data. MCP stands for Model Context Protocol, the standard by which Claude connects to outside tools and data services. The second part is a set of six research skills that ship with the plugin. A skill is a packaged set of instructions that Claude can draw on for a particular kind of task.

The marketplace listing names the kinds of information that become available once ASOSpy is in place. Claude can find apps, and it can read installs and revenue estimates. It can also read top charts, which are the store rankings of apps, along with keyword research, user reviews and ad data. The listing describes this coverage as spanning both the App Store and Google Play.

One word in that description matters for interpretation: the listing calls the revenue figures estimates. A number that Claude reports from ASOSpy about an app's revenue should be read as ASOSpy's estimate.